**Q: Does every employee have to hook up Notion and Dropbox to Claude by hand?**

Not if the organization uses Claude auto-connect, which Anthropic announced in beta on eligible Team and Enterprise plans. With auto-connect, connecting an app like Notion, Atlassian or Dropbox is a one-time setup. After that, employees are connected to the tool the first time they use it in Claude, instead of connecting each one individually. Anthropic adds that Claude works within a user's existing permissions whichever way a tool is connected.